"How to enable JSON mode" is the Claude Cookbook entry recommended for getting structured JSON data from Claude without using tools. The recommendation comes from another recipe, "Extracting structured JSON using Claude and tool use" (published April 3, 2024), which gets its JSON by defining custom tools whose `input_schema` describes the output shape. Readers of that recipe who prefer not to define a tool are pointed to the JSON mode cookbook as the alternative.